API capacity challenges led one Claude customer to use two access routes instead of one. Performance metrics from the past 30 minutes determine automatically whether Google Cloud's Vertex AI or the native Anthropic API is used, with the stated aim of ensuring optimal response times. Anthropic's customer story identifies this as the dynamic routing system implemented by Tidio, the e-commerce customer service platform.